**Weighing three staffing or expansion futures**

A manager choosing among three staffing plans, or an organization considering different paths for program expansion, faces the same kind of question as someone comparing budget outcomes: several futures, and a need to see which one hurts. The technique used for budget comparisons carries over. Describe the options in a chat with Claude and request the scenarios side by side, since that approach applies to any question with multiple scenarios.